Priya works on the security team at a logistics firm that has a Claude Enterprise account. She is updating an internal list of the Claude activity her team can pull records for, and a colleague asks whether conversations held with Claude in the browser belong on it yet.

They do, with a beta label. On September 18, 2026, Anthropic's changelog announced that the Compliance API's local session endpoints now also return transcripts of Claude in Chrome sessions. Those sessions are the work people do with Claude in the browser, and a transcript is the record of one such session.

Two conditions go into Priya's entry: the feature was announced in beta, and it is for Claude Enterprise organizations. She adds Claude in Chrome to the list, names the local session endpoints as the place the transcripts come from, and records the announcement date.